**`external_storage_ids`**

`external_storage_ids` is an optional string array found in the `safeguards_storage` field of an `org_workspace_policy_updated` activity when the field's `type` is `required_specific`. Anthropic's Compliance API returns these activities from `GET /v1/compliance/activities`. The array lists, in order, the tagged IDs of the External Storage not bound to a user profile that a Workspace may use for its safeguards data.

```json
"safeguards_storage": {
  "type": "required_specific",
  "external_storage_ids": ["<tagged storage ID>"]
}
```

The value in angle brackets stands in for a real tagged ID.